In a C# meal-kit support app, each request names a few stand-in models alongside the main one. The developer changes the main model to `claude-opus-5-6`, leaves the stand-ins as they were, and starts seeing rejected requests.

Those stand-ins live in the `fallbacks` list, a beta feature of the Messages API, spelled `Fallbacks` in the C# and Go SDKs. When the request is for Claude Opus 5.6, the list may name only permitted fallback models; otherwise the request can return a 400 error. An entry that worked with the previous main model is therefore not safe to carry over unchecked.

The developer compares every entry in `Fallbacks` against the fallback models permitted for Claude Opus 5.6 and removes or replaces the ones that aren't on it. Teams coming from Claude Sonnet 5.6 should replace any Sonnet model named as a fallback.